Keep the digest you verified, even when Helm disagrees with it while deploying an MCP tunnel chart for Claude Enterprise. The value that the registry offers may come from a chart that was replaced. First confirm the version and digest against the MCP tunnel releases page or your own records. If neither is wrong, the matter goes to your Anthropic account team, and an urgent change can proceed with `:<chart-version>` dropped from the chart address. Helm reports this situation as `chart reference digest mismatch`.